**The `send()` function in the `webhook.ts` channel example**

`send()` broadcasts outbound text to every listener on the `/events` stream in `webhook.ts`, a TypeScript example of a Claude Code channel (an MCP server that pushes events into a session). It formats each line as a `data:` line and passes the chunk to all connected listeners. Two handlers call it: the `reply` tool handler and the permission request notification handler. A real bridge would POST to its chat platform instead. Channels are in research preview, with explicit enablement required for Team and Enterprise organizations.

```ts
const listeners = new Set<(chunk: string) => void>()
function send(text: string) {
  const chunk = text.split('\n').map(l => `data: ${l}\n`).join('') + '\n'
  for (const emit of listeners) emit(chunk)
}
```